**A `KeyError` when logging file changes**

Wen's change log crashes with `KeyError: 'file_path'`. She built it for an agent that uses the Claude Agent SDK for Python, and she assumed a result would reuse the key names of the request.

The `Edit` tool, which replaces text in a file, takes snake_case input but returns camelCase output. `filePath` names the edited file, `oldString` is the replaced text, and `newString` is its replacement. `originalFile` holds the file's contents from before the edit and may be None. `replaceAll` reports whether all occurrences were replaced, and `userModified` reports whether the user altered the proposed edit before accepting it.

```python
def log_edit(output: dict) -> None:
    print(output["filePath"], output["oldString"], "->", output["newString"])
    if output["userModified"]:
        print("user changed the proposed edit")
    if output["replaceAll"]:
        print("all occurrences replaced")
```

Any code of hers that uses `originalFile` has to handle the None case.